"Did my allowance just disappear?" a copywriter named Jonas asked his agency's administrator after hearing that Claude Enterprise now bills by consumption. He had a campaign deadline that week and had started saving drafts elsewhere in case his access worked differently tomorrow.

The administrator checked Organization settings > Members and saw Standard and Premium seats, the mark of an older seat-based Enterprise plan. Those plans have not changed. The agency's seat types, usage limits, and usage credit options stay exactly as they are until the organization migrates to the current usage-based billing model, in which seats buy access and usage is charged separately. Jonas could keep working under the same limits he already knew. The administrator added one caveat for the agency's leadership: the seat-based model cannot continue past the next contract renewal, so the present arrangement has an end date.